Henrik runs a local server as a child process and reads everything it says from one pipe. He has been guessing which of his listeners an incoming message belongs to by looking at its method name, and the guesses go wrong.

The Model Context Protocol (MCP), version 2026-07-28, labels each message. Every notification delivered on a subscription stream carries `io.modelcontextprotocol/subscriptionId` in `_meta`. Its value is the JSON-RPC `id` of the `subscriptions/listen` request that opened the stream, so a request sent with `"id": 1` yields an acknowledgment and later notifications with subscription ID `1`.

Henrik's pipe is the stdio transport, where all messages share a single channel. There, clients MUST use this field to correlate notifications with their originating subscription. He keeps a map from request `id` to handler and looks up the subscription ID of each notification.